**What are the exact clicks to attach an Anthropic-issued grant to a custom role on Claude Enterprise?**

You need to be an Owner or Primary Owner, and Anthropic must already have issued the grant (an approved program) to your organization.

1. Go to Organization settings > Roles on claude.ai or in the Claude Desktop app.
2. Select "Add role" to create a role. For an existing one, open the three-dot menu at the end of its row and select "Edit role."
3. On the Details tab, enter a Role name. Under Groups, choose the groups whose members should get access.
4. On the Models tab, scroll to the Grants section.
5. Check the box for each grant that the role should have, then select "Save."

Members also need the role type "Custom" on the Members page.